**Q: What happens if an edit through `/privacy-legal:customize` contradicts something else in my profile?**

The `customize` skill in the privacy-legal plugin of anthropics/claude-for-legal tells Claude to flag the tension whenever a change would make the privacy profile internally inconsistent. It gives two examples. One is a profile that says "processor only" while controller playbook positions are active; the plugin's playbook for data processing agreements holds positions both as processor and as controller. The other is a profile that says "no EU nexus" while standard contractual clauses (SCCs) are in the default template. The guardrail is titled "Flag internal inconsistency."